**What Claude can reach when an unconnected Slack member sends a DM**

To predict what Claude can reach in a one-to-one DM with someone who has no Claude account, picture a channel that person creates in the same Slack workspace. The bundles available in that channel, meaning admin-configured access such as credentials and repository grants, are the ones available in the DM. Personal connectors are absent, since the person has no account to supply them. Claude Tag works this way because the DM session, like a channel session, runs under Claude's own identity.